Limit enforcement on the Claude API serves two goals. One is to prevent misuse of the API, and the other is to manage capacity. The enforced limits are rate limits, which cap requests per minute (RPM) and tokens per minute (TPM), and spend limits, which cap the monthly cost of API usage. Both kinds are organized into usage tiers, and each organization is on one of those tiers.